**A stopped and re-created loop shows up only once in Claude Code**

Suppose you stop a `/loop` task in a Claude Code terminal session and later create it again with the same prompt. Your usage breakdown shows one row for it rather than two, because the prompt is what identifies the row. This behavior belongs to the Loops part of `/usage`, which lists the heaviest recent session-scoped scheduled tasks for Pro, Max, Ultra, Team, and Enterprise subscribers on v2.1.242 or later.